**No surprises about which rates apply**

To know before sending a Claude API request which models' prices it could be billed at after a refusal, a developer has to know which models could run. Spelling them out settles that question in advance, though keeping the names current then becomes the developer's own job. The place for those names is the `fallbacks` field of server-side fallback, the beta feature that retries a refused request on another model.